**Least infrastructure work for a Claude agent?**

*Two-person team. We don't want to host the agent's runtime. I thought we'd always have to run that ourselves.*

You don't have to. Claude Managed Agents is the path where Anthropic hosts three things for you: the agent loop, tool execution, and the runtime. Of the three ways to build with Claude, it offloads the most implementation. The other two leave more with your team. With the Claude Agent SDK, you get the loop and tool execution but operate the process they run in. With the Messages API, you write the loop and run your own tools and infrastructure. The paths trade control against offloading, and Managed Agents sits at the offloading end.